**How a user is identified in organization analytics**

A tagged id and an email address identify a person in an organization within the beta organization Analytics API on the Claude platform. The id, in a form like `user_...`, is the string field `id`, and the address is the string field `email_address`. A third field, `type`, always holds `"user"`. Together the three fields make up the object named `BetaAnalyticsUser`.

```
type: "user"
id: string
email_address: string
```